A customer service coordinator has a long request in which one item never says what it is made of, and she fears the whole response will stall. The quote-build skill in the Claude for Manufacturing plugin keeps it moving. Claude loads the intake form, skips any line item with no quantity or no material, quotes the rest, and lists what is blocked and why. The skill's illustration is a 40-line RFQ with one underspecified item, which "produces 39 prices and one question, not silence."

Next, Claude finds comparables, which are prior jobs similar enough to inform the price. For each one it must show two things: what made that job comparable and how the new job differs from it. The coordinator gets prices for the complete lines and a named gap to raise with the customer.